**`--mcp-config` and `--strict-mcp-config` with `managedMcpServers` in Claude Code**

`--mcp-config` and `--strict-mcp-config` are per-run Claude Code flags that keep their meaning alongside `managedMcpServers`, the managed setting that provides remote MCP servers (v2.1.259 or later), as long as `managed-mcp.json` is not deployed. A server passed with `--mcp-config` under a provided server's name replaces it for that run and is checked against the `allowedMcpServers` allowlist. `--strict-mcp-config` leaves out provided servers along with every other configured server. Once `managed-mcp.json` is deployed, both flags follow that file's exclusive-control behavior instead.